An agricultural co-op adds a second weather data host to the token that Claude already uses. The update contains only the longer host list, and it fails with `400` and `credential_auth_required`.

The Claude Tag API (beta, Claude Enterprise only) demands the secret in two kinds of Bundle credential update. One is any change that lets the credential match requests it didn't match before, which includes adding a host or replacing one. The other is a change to a setting inside `auth`, the object holding the secret and its settings, for example `scope` or `token_endpoint`.

The co-op's change is the first kind. Retrying with `auth` included, holding the credential's `type` and its secret, clears the error. Reading the credential back won't supply that value, because responses leave secret fields out. A rename through `display_name` alone needs no secret.